**Decision guide: is this hill-climbing round worth running?**

When you improve a Claude-powered app round by round against a fixed eval, each round costs a full eval run. Check a candidate change against the noise floor first. The noise floor is the amount by which a metric can move through chance alone, and a change with a smaller effect than that gets kept or reverted mostly by luck.

**1. How much could the fix gain?** Count the cases that show the failure behavior you are targeting and add up what they lose on the metric. A fix cannot recover more than that amount, so the sum is a ceiling you can set beside the noise floor before spending anything.

**2. The ceiling clears the floor.** Run the round, and aim for the full gain by fixing the behavior at its root. Rewrite the section that causes it, or add the rule or capability that is missing, rather than rewording one line.

**3. This ceiling is inside the floor, but another behavior loses more.** Target the other behavior instead.

**4. No single behavior loses enough.** Treat the loop as stalled. Do not inflate the change to make it look bigger. Categorize the remaining failures, and offer the user more reps (repeated runs of each case) or more cases in the round's status message, since those are what bring the noise floor down.

**5. The user asked for this fix by name.** It still gets its round. If you expect the result to land inside the noise floor, say so in that round's status message.

The test applies equally to a change proposed by the analyzer subagent that reads the transcripts and to one you write yourself.